Roughly 25% of one company's go-to-market organization logged in to practice on their own time in the month before Anthropic's case study. "That wasn't mandated," said SVP of Operations Britt DeJohn, who also put the drop in escalations at up to 20% during the first two months of rolling out a new product or feature. Ramp time, the period reps need to get comfortable with a new product, now averages 1 month of structured roleplay and certification instead of 3 to 6 months. These results came from the dealer roleplay agent that Impel built with Claude.